Context decides what matters most when someone's code is being examined, and heuristics steer the work. Instructions for such a job can stay broad: look at structure and organization, check for bugs or edge cases, propose readability and maintainability improvements, and confirm that project conventions are followed. Claude picks its own route, like a robot in an open field where many paths succeed. In an Agent Skill, this treatment of code review is called high freedom, and it is written as text-based instructions.